**The crop tool for Claude vision tasks**

A crop tool lets Claude "zoom" in on the relevant regions of an image, and an agent skill can serve the same role. Anthropic presents it as a proven way to further boost performance beyond the improved vision of Claude Opus 4.5 and Claude Opus 4.6. Testing has shown consistent uplift on image evaluations when Claude can zoom. A recipe for the tool is available from Anthropic at https://platform.claude.com/cookbook/multimodal-crop-tool.